**Lost track of where I am mid-install. Which directory do the MCP tunnel commands run from, and what should be in it?**

Work from the deployment directory, named `mcp-tunnel` in the Docker Compose setup for a Claude Enterprise MCP tunnel. Once you have created it, the remaining setup commands run there. It holds:

* `.env`, with the tunnel ID, the tunnel domain and the two image addresses
* `docker-compose.yaml`
* `config/`, for `mcp-proxy.yaml` and `tunnel-client.yaml`
* `data/`

The first command creates the directory and enters it:

```bash
mkdir -p mcp-tunnel/config && cd mcp-tunnel
```

Check the name before you run that. If a tunnel stack on this host already runs from a directory called `mcp-tunnel`, pick another install name. Reusing the name replaces the running stack's containers and can overwrite its files.